Each pairing of one Claude Tag Bundle with one Slack channel or Slack workspace has its own record. The beta Claude Tag API, which only Claude Enterprise organizations can use, calls that record a Bundle target. Its object name is `beta_claude_tag_bundle_target`, and the resource that it sits on is `beta/organization/claude_tag/bundles/targets`.